The starting amount is the floor of a Claude API ramp limit, the cap on how fast an organization's token usage on a model can grow. A period of lower usage brings the ramp limit back down, but it never drops below the starting amount. That floor holds even for a model that the organization hasn't used recently. The starting amount varies by model and can change.